A negligent misrepresentation claim in New York needs either contemporaneous privity or a relationship "so close as to approach that of privity", per *Credit Alliance Corp. v. Arthur Andersen & Co.*, 65 N.Y.2d 536 (1985). That requirement departs from the baseline in Restatement (Second) of Torts § 552, which turns on justifiable reliance and pecuniary loss. The account comes from the jurisdiction table that the `claim-chart` skill, in the litigation-legal plugin of Anthropic's claude-for-legal repository, uses when loading elements for a civil chart.